# How to prepare a Team or Enterprise organization for Claude Code artifacts

Artifacts are interactive web pages that Claude Code publishes from a session to claude.ai, such as an annotated pull request or a dashboard. These steps take an organization from its first check of the settings to a page built from its own data. Steps 1 and 2 need an Owner.

1. **Check the main switch.** In claude.ai, open **Organization settings > Artifacts**. The **Artifacts** toggle there turns the feature on or off for the entire organization.

2. **Decide on public links.** A public link lets anyone view an artifact without signing in. Team and Enterprise plans have public sharing off by default. To allow it, turn on **External sharing**, which sits under the **Artifacts** toggle on the same page. Skip this step if your organization uses customer-managed encryption keys (CMEK), because its members can't share artifacts publicly.

3. **Update the network allowlist.** If your organization restricts outbound network access, allow `*.claudeusercontent.com` in addition to `claude.ai`. The viewer on claude.ai loads every artifact from a sandboxed origin under that domain. Pages can also load fonts and JavaScript libraries from third-party hosts, such as Google Fonts and cdnjs.

4. **Give Claude data to work with.** Connect MCP servers to Claude Code. Claude can then pull data from them into an artifact while it builds the page.

5. **Publish a first page.** In a session signed in to a claude.ai account, ask for one in plain language:

```text
Build a dashboard artifact of last week's deploy failures by service and keep it updated as you investigate.
```

The page stays private to its author until the author shares it from the page header.